The lbo-model skill, which completes LBO (Leveraged Buyout) templates in Anthropic's anthropics/financial-services repository, has a specific rule for running inside Excel, in an Office Add-in / Office JS environment. There Claude is told to use Office JS directly and not Python/openpyxl. Work goes through `Excel.run`, and formulas are written to `range.formulas`:

```js
Excel.run(async (context) => {...})
range.formulas = [["=B5*B6"]]
```

Anything that should be a calculation must never be set through `range.values`. Excel recalculates natively in the live workbook, so no separate recalc step is needed.